Leila leads a university department's admin team and is planning a cleanup of its Claude teams. Before proposing which to retire, she wants to see which team rosters her fellow administrators still open, since change records say nothing about looking.

The Claude Compliance API activity feed records reads of RBAC (role-based access control) groups as well as changes. Two types fit her question. `group_list_viewed` means that an admin viewed the list of RBAC groups; it has no `group_id`, so it cannot be tied to a single group. `group_member_list_viewed` means that an admin viewed the members of one RBAC group, and its `group_id` says which.

```
GET /v1/compliance/activities?activity_types[]=group_list_viewed&activity_types[]=group_member_list_viewed
```

For a per-team tally, Leila counts `group_member_list_viewed` entries by `group_id`, and `actor` shows which admin looked.